**`MessageCreateParams::builder()` in a Rust Bedrock program**

`MessageCreateParams::builder()` assembles the request that the Anthropic Rust SDK sends to Claude on Amazon Bedrock (`bedrock-runtime`): the model ID, `max_tokens`, and messages made with `MessageParam::user`. The finished params go to `client.messages().create(params).await?` inside an async `main` marked `#[tokio::main]`. The `anthropic-version` header on the client is needed for models numbered 4.6 or lower, such as the one below.

```rust
use anthropic::{
    platforms::bedrock,
    types::messages::{MessageCreateParams, MessageParam},
};

#[tokio::main]
async fn main() -> anthropic::Result<()> {
    let client = bedrock::ClientBuilder::from_env()
        .region("us-west-2")
        .default_header("anthropic-version", "bedrock-2023-05-31")
        .build()?;

    let params = MessageCreateParams::builder()
        .model("global.anthropic.claude-opus-4-6-v1")
        .max_tokens(256)
        .messages([MessageParam::user("Hello, world")])
        .build();
    let message = client.messages().create(params).await?;
    Ok(())
}
```